**Q: I do maritime work and some international arbitration. None of that sounds like the usual commercial/privacy/litigation menu. Will the Legal Builder Hub setup force me to pick the nearest box?**

It isn't meant to. The legal-builder-hub cold-start-interview skill names both of those as practices that may not fit, along with public international law, amicus-only work, academic consulting, pro bono panels, tribal court and military justice. In such cases it tells Claude to ask you to describe the practice in your own words: what you do, for whom, in which jurisdictions and forums. Claude is to build the profile from that and flag which template fields were filled, adapted or left empty. The skill's reasoning: "A profile built from a forced fit is worse than a sparse profile built from what's actually true."